A task started in the Claude Code chat panel inside VS Code can be carried on from a terminal. Open the terminal in the same folder where the chat panel conversation began, because that is where the command must be run. With the standalone Claude Code CLI installed, type the following and choose the conversation you want to continue:

```bash
claude --resume
```

The `--resume` flag is what moves a VS Code extension conversation over to the command-line interface.